A property-management firm sorts dependency updates for its tenant-message drafter by a simple rule of thumb: if only the middle number changes, nothing can break. The ops lead wants to know whether the Claude library honors that.

Mostly, but not completely. The Anthropic Python SDK, published as `anthropic`, generally follows SemVer (semantic versioning, specified at https://semver.org/spec/v2.0.0.html), where versions read major.minor.patch. The exception is that certain backward-incompatible changes may ship in a minor version rather than waiting for a major one. Three kinds qualify: changes touching only static types without breaking runtime behavior, changes to internals that are technically public but not intended or documented for external use, and changes not expected to affect the vast majority of users in practice. For this package, the firm should run its tests on minor updates too, instead of waving them through.